`"omitted"` is a value of `thinking.display`, the Claude Messages API field that sets which text thinking blocks hold. It leaves reasoning blocks and progress update blocks empty. A stream sends no thinking text under this value, so the answer starts sooner. It needs no beta header.

```json
{"thinking": {"type": "adaptive", "display": "omitted"}}
```